An MCP tunnel release with no certificate-renewal CronJob, no setup component run and no API calls from the chart is running without programmatic access. On Claude Platform, where MCP tunnels are in research preview, that path lets an operator skip Workload Identity Federation and supply the tunnel token and certificates by hand. The value in Anthropic's Helm chart that produces this behavior is `setup.enabled`, set to `false`:

```yaml
setup:
  enabled: false
```